**`--fork-session` and `claude stop` after a refused resume**

`--fork-session` makes Claude Code resume a copy of a conversation. It is the flag to add when `claude --resume` declines to open a running background session, which happens with flags such as `--max-turns` or when agent view is turned off.

```bash
claude --resume <session> --fork-session
```

`claude stop <id>` is the alternative when agent view is on. Stop the session, repeat your original command, and the conversation itself continues with your flags applied.